`tools` is part of what each `thinking` block's `signature` records on Claude API models with preserved thinking, such as Claude Opus 5.5, but the array's order is not. Tools are compared as a set keyed by name, so reordering them breaks nothing. A tool marked `defer_loading` is outside the comparison only for a time: it is ignored until a tool result, a tool-search result or a `tool_addition` names it, and from then on it counts.